Suppose a chat on Claude Haiku 5.5 runs at `low` effort, the cheapest level of token spending, until one harder question deserves `high`. Raising the level for that turn while keeping the prompt cache is possible on supported platforms, provided the conversation uses adaptive thinking. If thinking was turned off with `thinking: {"type": "disabled"}`, the switch fails with a 400 error and the level cannot change mid-conversation. The mechanism for the switch is a per-message `output_config` that carries the new `effort` value.